A game studio's quest design tool calls Claude through Amazon Bedrock's `bedrock-runtime` endpoint. Writers complain that nothing moves on screen while the model reasons about branching plots. The tools programmer wants progress text and needs to pick a model that suits this endpoint.

Thinking titles are short status lines streamed during Claude's thinking. On `bedrock-runtime` they are in beta on the Messages API, with no caveat about the beta header, for these models:

- Claude Fable 5.2, Fable 5.1 and Fable 5
- Claude Mythos 5.2 and Mythos 5.1
- Claude Opus 5.6, Opus 5.5, Opus 5, Opus 4.8 and Opus 4.7
- Claude Sonnet 5.6, Sonnet 5.5 and Sonnet 5
- Claude Haiku 5.5

With any of them, the programmer streams the request, sets `thinking.display` to `"titles"`, and sends `thinking-display-titles-2026-12-01`. Claude 4.6 and earlier models on this endpoint might reject that header with a 400 error.